**Connected** now shows beside the AWS KMS key, and the admin for a farm-equipment repair assistant wants her new "production" workspace to start using it.

On Claude Platform, a customer-managed encryption key (CMEK) is put to use by attaching it to a workspace in the Claude Console:

1. At the top of the Data retention page, pick the workspace from the dropdown menu.
2. Under **Encryption key**, choose the key and click **Save**.
3. Tick the checkbox confirming that you have read the CMEK documentation, then click **Confirm**.

The message **Workspace settings updated.** follows. She should double-check the workspace name first, since attaching can't be undone: the key can't be removed or replaced. The workspace must retain data, and a new one is ideal because existing data stays under Anthropic's key.